After handing his first few jobs to Claude Cowork, a freelance translator named Luc has run dry. He knows he could delegate more, yet when he looks at his to-do list, nothing stands out as a candidate. Asking friends what they delegate has produced only vague answers.

The Claude use-case library is the resource to turn to here. It can be filtered to Claude Cowork, and that filtered view offers ideas and inspiration for what to delegate next. The Claude Academy course "Introduction to Claude Cowork" points learners to it for this purpose. Luc can open the use-case library, apply the Claude Cowork filter, and compare what he finds with his own list to choose his next task for Claude.